**Q: I'm sketching out a system where a few AI agents talk to people over email, and I haven't settled on the design yet. I assumed the AgentMail plugin only handles the mechanics of sending mail and has nothing on design. Is that right?**

No, it covers design too. The AgentMail plugin in the Claude marketplace includes a component named `agent-email-patterns`, which deals with architecture patterns for AI agents that communicate over email. Its topics include why agents need dedicated inboxes rather than human email accounts, the tradeoffs among infrastructure and provider choices, and the one-inbox-per-agent pattern. For a system with several agents, `agent-email-patterns` is the part of the plugin that addresses those architecture questions.